Context-based cancellation and functional options are how Go code works with the Claude API through `github.com/anthropics/anthropic-sdk-go/v2`, the official Anthropic Go SDK, now at `2.27.0`. A .NET project has a different route: if it can use a library built for .NET Standard 2.0 or later and wants `IChatClient` integration, it installs the NuGet package `Anthropic`, the official C# SDK, now at `13.25.0`.